"Best effort" is the delivery level of live previews in Claude Managed Agents (beta), the opt-in feature that streams assistant text as `event_delta` fragments while the model generates. Under load, the server may shed deltas for an event, so the text a client has accumulated can be incomplete. For that reason an accumulated preview is never to be treated as the final message. The buffered `agent.message`, emitted after the model request finishes, arrives complete whether or not deltas were shed, and the client should render its content in place of the preview.